A two-person team runs a recipe-planning chatbot on the Claude API. Each request resends a long system prompt and the whole chat so far, and the input bill keeps climbing. Nobody has time to study where cache markers belong.

Prompt caching fits this case: a repeated request prefix is read from a cache at a small fraction of the input price. Two routes need little setup. With automatic caching, the platform chooses the cache breakpoints (the markers for where a cached prefix ends) itself. Alternatively, Claude Code ships with the Claude API skill, which can retrofit caching onto an integration that already exists. The team opens the project in Claude Code and enters one prompt:

```text
/claude-api add prompt caching to this integration
```